A snapshot test in a podcast show-notes generator asserts one exact error code for "unlinked customer, wrong API key". The developer wonders whether that assertion is safe to build the production `switch` statement on.

It isn't. Claude Platform OAuth linked billing (beta) has two `403` codes whose causes overlap: `user_profile_billing_not_authorized` and `user_profile_not_billable`. A request that fits causes of both can get either one, and the wrong credential for a customer who also isn't linked is exactly such a request.

Let the test accept both codes, and send them to one branch in production. Diagnose them the same way: start with the causes of the code you received, and if none explains the refusal, go through the other code's causes too. Here both the credential and the missing link need fixing, whichever code came back.